Marcus builds internal tooling and has been happy letting an LLM give pass-or-fail verdicts in Claude Code. Now he needs an outcome that a simple verdict cannot express, and rewording the prompt gets him nowhere.

A prompt hook (`type: "prompt"`) answers with only `ok`, `reason` and the optional `impossible`, and Claude Code applies defined per-event behavior to that answer. For finer control on any event, Marcus should use a command hook, a shell command that reads the event's JSON from stdin and can return that event's own decision control fields. Examples include `permissionDecision: "deny"` on `PreToolUse`, `hookSpecificOutput.decision.behavior: "deny"` on `PermissionRequest`, and `hookSpecificOutput.retry` on `PermissionDenied`. The last two reach outcomes a prompt hook cannot: its `ok: false` does not deny a `PermissionRequest`, and it cannot set `retry`.